Two co-founders of a small consultancy want the same role-specific help from Claude. One works in Claude Cowork and the other in Claude Code, and neither knows how to get it set up.

The plugins in Anthropic's anthropics/knowledge-work-plugins repository install differently in each product. In Cowork, the first founder installs them from claude.com/plugins.

Claude Code takes two steps, in order. The second founder adds the marketplace first and then installs a specific plugin, here the sales plugin:

```bash
# Add the marketplace first
claude plugin marketplace add anthropics/knowledge-work-plugins

# Then install a specific plugin
claude plugin install sales@knowledge-work-plugins
```

The first command names the repository, and the second names the plugin and the marketplace it comes from. Once installed, plugins activate automatically, so neither founder has a further step to switch them on.